Group-based Claude Code settings, which let Owners on Enterprise plans give each group of members its own server-managed configuration, draw their groups from one of two places. A group can come from the organization's identity provider through SCIM, or it can be created in the admin console. Either kind can then be given its own Claude Code configuration.